**Worked example: a first Android run of a Zoom Video SDK Flutter app**

A developer has a Flutter app that uses the Zoom Video SDK and wants to see it run on Android. She follows the Flutter setup guide from the Zoom plugin, a partner-built Claude plugin in Anthropic's knowledge-work-plugins repository.

She starts with the Android host app. In the app module she sets `minSdk` to `28`, the lowest value the guide allows. She adds runtime permissions for the camera and the microphone. Bluetooth connect is required only where applicable, so she adds it if it applies to her app.

Her first build fails during Java compilation with the message `ZoomVideoSDKDelegate not found`. The guide's fix for that error is to declare the Zoom Android artifacts as dependencies of the app module, so she adds five lines at the guide's version, 2.3.10:

```kotlin
dependencies {
  implementation("us.zoom.videosdk:zoomvideosdk-core:2.3.10")
  implementation("us.zoom.videosdk:zoomvideosdk-videoeffects:2.3.10")
  implementation("us.zoom.videosdk:zoomvideosdk-annotation:2.3.10")
  implementation("us.zoom.videosdk:zoomvideosdk-whiteboard:2.3.10")
  implementation("us.zoom.videosdk:zoomvideosdk-broadcast-streaming:2.3.10")
}
```

Next, her emulator proves unstable at startup, which is the case in which the guide says to run on a real phone. She uses ADB, the Android Debug Bridge. The pairing address and pairing code come from Wireless debugging, while the connect step takes the mDNS connect port.

```bash
adb pair <ip:pair-port> <pair-code>
adb connect <ip:connect-port>
adb devices -l
```

The last command lists the devices. With the phone connected, she puts its device ID into the run command, which carries the `--debug` and `--no-resident` flags:

```bash
flutter run -d <device-id> --debug --no-resident
```